**I'm new to this and about to connect Orla to Claude. Will Claude see my full card numbers and IBANs, including ones typed into a transaction note?**

Not by default. The Orla connector for Claude masks what Orla calls requisites: card numbers, IBANs and wallet addresses come back as a short tail such as 4417. The masking applies in the field itself and inside free text. Orla's explanation is that everything an agent reads is passed to a model somebody else runs. The owner can turn full detail on for one grant of access, and the screen where that is done tells the owner exactly what it means.